The choice of account is yours when a person with an active session is handled as logged out and then signs in as someone else while adding your connector in Claude. Whichever account you pick, log them in to it and display it on the permission screen, the page where they allow access. One thing stays forbidden in this beta sign-up flow with Claude: storing the signed-in person's `sub` on the account that the browser was logged in to beforehand.